**Two side effects of a summary during a stage-lighting render**

While a theater's lighting-design assistant waits on a slow preview render, its Claude Messages API conversation gets summarized. The render is an async tool call, and the summary is a `compaction` block from compaction at a token threshold (`compact_20260112`). The developer asks what can go wrong next.

The first effect concerns prompt caching. If Claude's response ends at the `compaction` block and the render's late result (the outcome sent after the fact) comes right after it, the cache can be invalidated from the call's latest result before the block on.

The second concerns preserved thinking and its prefix check. After the summary, dropping or editing a call that was still running at that point, or that call's latest result before it, can fail the check. What follows a failure depends on the model. The developer therefore leaves the render call and its last result exactly as they were.